`client.beta.deployments.run` runs a beta Managed Agents deployment from the Anthropic TypeScript SDK. It takes `deploymentID` first, followed by an object of request parameters, and calls `POST /v1/deployments/{deployment_id}/run`. Its return type sets it apart from methods such as `pause` and `archive`: it returns a `BetaManagedAgentsDeploymentRun`, not the `BetaManagedAgentsDeployment` object.

```
client.beta.deployments.run(deploymentID, { ...params }) -> BetaManagedAgentsDeploymentRun
```